**Harness runtime of riv2025-long-horizon-coding-agent-demo**

The harness of riv2025-long-horizon-coding-agent-demo, meaning the system that runs the agent, uses AWS Bedrock AgentCore (Graviton, ARM64) as its container runtime. Agent orchestration is done with Python 3.12 and two packages, `claude-agent-sdk` and `bedrock-agentcore`. The AI model is reached through Amazon Bedrock under this identifier:

```
us.anthropic.claude-opus-4-6-v1
```

The repository was built for the AWS re:Invent 2025 demo and is archived.